**`.env` is written. How do I bring up self-hosted Claude Managed Agents on Compose and tell when the server is up?**

From the release archive's `compose` directory, run two commands. The first builds and starts the stack, and the second follows the server's log:

```bash
docker compose up --build -d
docker compose logs -f cma-server
```

Watch for a line containing `msg="cma-server listening"`. Once it appears, press Ctrl+C to stop following the log. The next step is the readiness check: request `http://127.0.0.1:8400/cma-server/readyz` and look for `"status":"ready"`. Use `docker compose` from the Compose plugin for these commands, not the older `docker-compose`.